A junior attorney has a draft policy change in hand, along with a warning that the rule behind it couldn't be confirmed as in force. He doesn't know what to do first.

Memos from the `/policy-redraft` skill, part of the regulatory-legal plugin in Anthropic's claude-for-legal repository, end with a next-steps decision tree. Its five template options are apply and get sign-off, get more info, escalate, watch and wait, and something else. Claude is told to customize them to what the redraft actually produced.

Two adjustments are spelled out. If the rule status is unverified, as in his case, option 2 (get more info) moves up. If the policy owner isn't set, option 3 (escalate) gets specific.